The Python server behind a call-center quality-scoring product loads its credential into a global variable at startup and reuses it for weeks. That habit doesn't suit the call that begins a customer's approval to pay for Claude. In Linked billing, part of the Claude Platform OAuth beta, the app authenticates its pushed authorization request to `auth.claude.com` with a client assertion: a JWT from the app's identity provider, issued for the app's **Expected audience**. Two fields carry it, a fixed type string and the JWT itself. Because the JWT in the file rotates, read it again for each request:

```python
import os
from pathlib import Path

auth_fields = {
    "client_assertion_type": "urn:ietf:params:oauth:client-assertion-type:jwt-bearer",
    "client_assertion": Path(os.environ["CLIENT_ASSERTION_FILE"]).read_text().strip(),
}
```

This JWT and the federation JWT that the SDK uses usually need different audiences, so keep them in separate files.